A user clicks a button in an app inside Claude and then sees either a request to allow a message or some text waiting, unsent, in their message box. Both outcomes are how Claude collects consent for a message that an MCP App sent with `app.sendMessage`. Allowing the message counts as agreement, and so does sending it from the box. These steps appear unless the user has already agreed to that app's messages, and without agreement in some form Claude won't act on what the app sent.